**Declaring a computer use tool with a display size**

A developer who defines a single computer use tool for `POST /v1/messages` in Claude's beta Messages API supplies the display's width and height as numbers. Both values are required, and they go in `display_width_px` and `display_height_px`. The tool is named `"computer"`. For the version described by the object `BetaToolComputerUse20251124`, the `type` string is `"computer_20251124"`.

```json
{
  "name": "computer",
  "display_width_px": 1280,
  "display_height_px": 800,
  "type": "computer_20251124"
}
```

The sizes 1280 and 800 only illustrate the shape.